Daniel is a developer who has been asked to add fraud protection to his company's web application. He has chosen a vendor but has never wired its product into an app, and he would like help with the steps while he works in Claude.

The vendor is Fingerprint, and the Fingerprint connector for Claude supports building as well as investigating. Developers can use it to build and integrate Fingerprint into their applications. According to the listing, they get guidance on setup, configuration and best practices without leaving the conversation. Daniel can open with one of the listing's suggested prompts, "Help me implement Fingerprint to protect my site," and then ask about setup or configuration in the same conversation. The connector is the Fingerprint MCP Server, which links Claude directly to Fingerprint's device intelligence platform.